**Asked the Claude cost report for a month, got a week. Why?**

The default page size is the cause. On the Claude API's legacy `GET /v1/organizations/cost_report` endpoint, the optional `limit` query parameter caps how many time buckets come back in one response, and it defaults to 7. Buckets are one day wide, so the default gives you at most seven days.

`limit` accepts values from a minimum of 1 to a maximum of 31. To allow up to 31 daily buckets in a single response:

```bash
curl -G https://api.anthropic.com/v1/organizations/cost_report \
    -H 'anthropic-version: 2026-10-21' \
    -H "Authorization: Bearer $ANTHROPIC_API_KEY" \
    -d 'starting_at=2025-08-01T00:00:00Z' \
    -d 'limit=31'
```

Longer ranges need more than one request, passing each response's `next_page` token as `page`.